`diagnoseVideo` is the Zoom Probe SDK call involved when a video diagnostic fails to render, with either an error or a blank target as the symptom. The Zoom plugin's troubleshooting guide, in Anthropic's knowledge-work-plugins repository, says to check that the renderer option key and the target both match the selected renderer. The `video-tag` renderer takes an HTMLVideoElement as its target. The WebGL, WebGL2 and WebGPU renderers take a canvas or offscreen canvas instead.